The overnight prospecting skill of Anthropic's business development team has Claude connect to Salesforce, sales tools like Apollo and Common Room, Gong, and the data warehouse. Claude performs deep research and then validates it against outbound guidance and ideal customer profile (ICP) criteria that the team has curated. John Albert wrote on August 7, 2026 that these pieces add context to help Claude work more like a business development rep at Anthropic.